**What the automated hardening check catches and misses**

New workflows in anthropics/claude-code-action need a manual look, because the automated check cannot see every job that calls Claude. It recognizes jobs that run the Claude Code action or mention `ANTHROPIC_FEDERATION_RULE_ID`, and it fails any of those without `runs-on: ubuntu-24.04-firewall` or `--permission-mode auto`. An allow list at `.github/egress-firewall.yaml` that is absent, empty, set to something other than `mode: enforce`, or lists a host containing `*` triggers a failure as well. The workflow performing this check is `.github/workflows/workflow-hardening.yml`.